**Authorization servers count as receivers in a key leak**

Every authorization server that accepts your deployment's grants belongs on the list of receivers when you apply the leak rules from the agent identity issuer setup. Those rules are to be followed immediately, each one of them. The same authorization servers must also revoke the tokens of your agents, and tokens revoked this way may still be accepted up to their expiry. This is how an operator of self-hosted Claude Managed Agents cuts off a leaked signing key for workload authorization grants, a beta feature.